**Does Claude impose a rotation interval on customer-managed keys, or need me to re-register the key after each one?**

Neither. With a customer-managed encryption key (CMEK), rotating the key material within the same key happens in your key management service (KMS), on whatever schedule you choose, and it needs no action in Claude. The one thing to do on your side is keep the earlier key versions enabled after you rotate. This applies to new material inside the same key. Moving to a different key altogether isn't rotation, and a workspace or organization that uses CMEK can't switch to a different key.